Can your company offer zero data retention (ZDR) to its customers on Amazon Bedrock at all, and do previously accepted terms extend to it? Those questions get settled before setup starts. Bring along a list of the AWS accounts in your plan, with the ones serving Claude Fable flagged, because a flagged account shouldn't be opted in until you have an answer. The people to send the list and questions to are your Anthropic account team.